`ElasticsearchBM25.index_documents`, a Python method in the Claude Cookbook guide "Enhancing RAG with contextual retrieval" (September 13, 2024), loads chunks into the Elasticsearch BM25 keyword index. It builds one action per chunk, sends them all with `bulk` from `elasticsearch.helpers`, then refreshes the index. The indexed `content` field is filled from each chunk's `original_content` key.

```python
actions = [
    {
        "_index": self.index_name,
        "_source": {
            "content": doc["original_content"],
            "contextualized_content": doc["contextualized_content"],
            "doc_id": doc["doc_id"],
            "chunk_id": doc["chunk_id"],
            "original_index": doc["original_index"],
        },
    }
    for doc in documents
]
success, _ = bulk(self.es_client, actions)
self.es_client.indices.refresh(index=self.index_name)
```